**Who can ask Claude to review a pull request from a fork?**

*An outside contributor opened a PR from their fork and commented `@claude review`, but nothing happened. They own the fork, so shouldn't that be enough?*

Owning the fork doesn't count. To request a Claude Code Review on a pull request from a fork, the commenter needs write access to the base repository, the one the pull request targets. Someone with that access should post the command. The usual comment command conditions also apply: use a new top-level comment rather than an inline comment, a review body, or an edit, put the whole command on one line at the start, and make sure the pull request is open. Comments from bots don't start reviews.